Every week a recipe app's team tweaks the wording of its ingredient-search tool, keeping the same name. Users resume month-old meal-planning chats on Claude Sonnet 5.5, the app sends the newest wording, and reasoning from those chats no longer validates.

Preserved thinking explains the symptom. On the Claude API each `thinking` block's `signature` records the set of `tools` in effect, so a same-name definition change is an edit to the conversation as sent.

The fix depends on one beta. Where `inline-tools-2026-09-15` is available, send the changed definition by value. Where it isn't, the recommended approach is to freeze each tool's text for the life of the conversation: store the definition the chat started with and replay it on every request. A resumed chat then uses stale wording, but its thinking blocks stay valid.